While writing a shared request helper for his university's IT team, Kwame has to decide which headers the helper may omit. One of its jobs is fetching the key configs of the team's Anthropic organization, and he is unsure whether the version header is mandatory for that call or what value to put in it.

For the Claude API's List External Keys endpoint, `GET /v1/organizations/external_keys`, the `anthropic-version` header is an optional string. Anthropic's example requests for this endpoint do send it, with the value `2026-10-21`:

```bash
curl https://api.anthropic.com/v1/organizations/external_keys \
    -H 'anthropic-version: 2026-10-21' \
    -H "Authorization: Bearer $ANTHROPIC_API_KEY"
```

The examples for Claude Platform on AWS and for Google Cloud (Anthropic managed) carry the same `anthropic-version: 2026-10-21` line. Kwame marks the header optional in his helper and uses that value by default.